Tomás is writing the first lines of a quiz app that everyone in a Zoom meeting will use together. He knows the app has to declare up front which Zoom features it will call, and he isn't sure which ones a shared, live experience requires.

The Collaborate mode example in the Zoom plugin for Claude (part of Anthropic's knowledge-work-plugins repository) shows the setup. Collaborate mode shares app state across meeting participants in real time. The example imports the Zoom Apps SDK from `@zoom/appssdk` and calls `zoomSdk.config()` with `version: '0.16'` and seven capabilities:

```javascript
import zoomSdk from '@zoom/appssdk';

await zoomSdk.config({
  capabilities: [
    'startCollaborate', 'onCollaborateChange',
    'connect', 'postMessage', 'onConnect', 'onMessage',
    'getMeetingUUID'
  ],
  version: '0.16'
});
```

The first two start the mode and report its state changes, the next four handle messaging between app instances, and `getMeetingUUID` supplies a per-meeting room identifier.